Running sessions carry on while later ones fail: in Claude Managed Agents (beta), this split is what follows from archiving a vault, the per-user collection of credentials. Consider a Python call made after the vault has been archived:

```python
session = client.beta.sessions.create(
    agent=agent.id,
    environment_id=environment.id,
    vault_ids=[vault.id],
    title="Alice's Slack digest",
)
```

This session references an archived vault, so it fails. A session that was already running when `POST /v1/vaults/{id}/archive` was sent is not ended by the archival.